A furniture-assembly app's developer tries to hash attachments in her prompt-screening service so she can recognize known manuals. No bytes ever show up to hash, and a long illustrated manual arrives as less text than she expected.

Her service is an AI security server for Inference hooks, the Claude Enterprise feature that requests an allow or deny verdict before inference. What it gets for a prompt is a prompt frame. For an attachment, that frame can hold metadata and extracted text, but never raw file or image bytes. The transcript might also hold only the parts of a document that Claude reads as text.

Prompt rules should therefore match on metadata and extracted text, and they won't inspect image-only content. The whole file appears only in a file frame from file checks (beta), only if an Owner turns on **Send file content**, and only for covered uploads.